Creating, updating and deleting workspace reservations in Zoom, along with updating workspace settings, fall under a single classic OAuth scope (a permission granted to an app). Those four APIs are the full list attached to `workspace:write`, the scope for editing workspace reservation information. The mapping is recorded in the file `skills/oauth/references/classic-scopes.md`, part of the partner-built Zoom plugin for Claude in `anthropics/knowledge-work-plugins`, which cites Zoom's developer docs at developers.zoom.us as its origin.